# Standard or offline installer: choosing by required egress

The installer you pick for Claude Desktop on third-party (3P) decides whether any Anthropic-operated host remains necessary once you have turned off the optional traffic. This guide assumes a device that uses neither the Enterprise Admin Console nor any optional feature, and that has all six connections to Anthropic off:

1. Crash, error, and performance reporting
2. Product analytics
3. Non-essential services (icons, artifact previews, MCP App widgets)
4. Auto-updates (on Linux, this also means keeping Anthropic's apt repository off the device)
5. The model catalog
6. The Web Fetch domain check in Code sessions

**Choose the standard installer** if devices can reach `downloads.claude.ai`. That host is the one Anthropic-operated destination left, and it supplies the VM workspace bundle and the Claude CLI binary at session start. Your inference provider is the only other required egress.

**Choose the offline installer variant** if you want the inference provider to be the sole required egress. This variant doesn't need `downloads.claude.ai`.

Two limits hold for either choice. First, some traffic to hosts other than Anthropic continues: the virtual machine that runs tasks checks directly for its own updates, and the app reaches certain hosts for Code sessions, which the Locked down profile names.

Second, the installer doesn't change where conversations go. If the provider is Microsoft Foundry, the Claude API, Claude Platform on AWS, or Claude Models on Google Cloud (Anthropic managed), conversation content arrives at Anthropic-operated infrastructure no matter which connections are off.